Two points get clarified at the start of creating a one-page company profile: that the format is a single slide, and whether the user has specific areas of focus. Claude is told to settle both before researching company data and building the slide. The clarification opens the step in which the Investment Banking plugin's `/one-pager` command, found in Anthropic's anthropics/financial-services repository, loads the skill that executes the work:

```
skill: "strip-profile"
```